The `read:compliance_activities` scope is not present on every Claude Console Admin API key (`sk-ant-admin01-...`). A key created while the Claude Compliance API was not enabled for the organization does not carry it. Calling the Activity Feed endpoint, `GET /v1/compliance/activities`, with such a key returns 403 Forbidden with `error.type` set to `permission_error`, even though the key itself is valid.